# How to wire up the current user's audio in the Zoom Video SDK for Web

These steps follow the examples in the event-handling guide of the Zoom plugin, a partner-built Claude plugin. Every listener is registered in the form `client.on('event-name', (payload) => { ... })`.

**Step 1: track the user's audio state.** Listen for `current-audio-change`, whose payload contains `action`, `type` and `source`. On 'join', `type` says whether the user joined by 'computer' or 'phone'. On 'muted', `source` holds a value such as 'active' or 'passive(mute all)'. The remaining actions are 'leave' and 'unmuted'.

```javascript
client.on('current-audio-change', (payload) => {
  const { action, type, source } = payload;

  switch (action) {
    case 'join':
      console.log('Joined audio via:', type); // 'computer' or 'phone'
      break;
    case 'leave':
      console.log('Left audio');
      break;
    case 'muted':
      console.log('Audio muted', source); // 'active', 'passive(mute all)', etc.
      updateMuteUI(true);
      break;
    case 'unmuted':
      console.log('Audio unmuted');
      updateMuteUI(false);
      break;
  }
});
```

**Step 2: prompt when the host asks for an unmute.** The `host-ask-unmute-audio` event carries a `reason`. The example logs it and shows the user an unmute prompt.

```javascript
client.on('host-ask-unmute-audio', (payload) => {
  console.log('Host requested unmute:', payload.reason);
  showUnmutePrompt();
});
```

**Step 3: recover from blocked auto-play.** When the browser blocks audio from playing automatically, `auto-play-audio-failed` fires. The example displays a button, and the user clicks it to enable audio.

```javascript
client.on('auto-play-audio-failed', () => {
  // Show button for user to click to enable audio
  showAudioEnableButton();
});
```

**Step 4: remove a listener when the app no longer needs it.** Call `client.off('event-name', handlerFunction)` with the event's name and the handler function.